A cell biologist has lab meeting tomorrow and one line on her list: turn this week's measurements of how the cells responded to the drug into one slide. It sounds like one job, but nothing in it says what to do first or how she would know it went right.

AI Fluency for Scientists (beta) on Claude Academy pulls this job apart into four steps:

1. **Clean the data.** Subtract background readings and remove samples that failed.
2. **Run the statistics.** Compare each dose of the drug with the untreated cells.
3. **Make the figure.** Plot the data and mark the significant differences.
4. **Draft the slide.** Put together a title, the figure and three lines of text.

She can check each step separately, and she reads the draft slide before anyone else sees it.